Rosa runs a small bakery and spends part of each Sunday working out which supplier bills she owes in the coming week. She already pays her bills through Melio and already uses Claude, and she wonders whether the two can work together so she can stop switching back and forth.

They can. Melio has a plugin listed on the Claude marketplace at claude.com/marketplace/plugins/melio. The plugin connects a Melio account to Claude, and its listing sums up the purpose this way: "Access your financial data, review what's due, and set up bills for secure payment in Melio." Rosa would open that page and choose "Add to Claude." Once the account is connected, she can reach her financial data from the chat, check what is due, and set up bills whose payment takes place in Melio.